**Q: Prospect intake makes three documents. Which ones get a compliance review?**

Two of the three. Step 4 of the prospect-intake skill in Anthropic's Claude for Financial Advisors plugin runs /compliance on output A, the Prospect Summary, and on output C, the What-to-Expect Memo. The skill's reason is that both are prospect-facing, so they fall under the same marketing/antifraud rules as client communications.

Output B, the Analyst Handoff, is treated differently. It is the detailed account breakdown that the firm's analyst team uses to build the full proposal. Because it is not prospect-facing, it stays internal and does not go through /compliance.